The head of IT at a furniture retailer keeps hearing about Claude from the marketing team and from nobody else. She wonders whether the company-wide Claude Enterprise rollout is really a one-department affair. The signal to read in Claude Enterprise analytics is active members, by group. It is a breadth signal, the kind that measures how many members use Claude, and it shows whether adoption is spread across groups or concentrated in one. She gets the group view from the Analytics API by group, or by joining the spend CSV to her group mapping. Where a group's count is low, she looks at access and awareness and asks two questions: does that group have Claude, and has it been properly enabled? The low count marks where to investigate and doesn't prove the cause.